A researcher who wants support for the whole arc of choosing a scientific problem, from first idea to execution plan, needs something that ties the separate steps together. In Anthropic's knowledge-work-plugins GitHub repository, that role belongs to a meta-skill that runs Skills 1-8 systematically and iteratively, builds in literature searches and keeps the documentation coherent. It is Skill 9, "Meta-Framework - Complete Problem Selection Workflow," one of the reference files of the Bio-Research plugin's scientific-problem-selection skill.